Is the model still active, when did it launch, and how soon could it be retired? For one Claude model, the answers are as follows. It is active, with the qualifier that verification is required, because access is limited to organizations verified by Anthropic. It was released on November 9, 2026. Its retirement will come no sooner than November 9, 2027. These lifecycle details belong to Claude Mythos 5.2, listed as "Active (verification required)".